**Q: I always mix these up. How do I hop to a specific character in a long prompt using Claude Code's vim mode, and repeat the hop?**

In NORMAL mode of Claude Code's vim editor mode, four motions take a character, written `{char}`, and each searches only the current line:

| Motion | Where the cursor lands |
| :- | :- |
| `f{char}` | On the next occurrence |
| `F{char}` | On the previous occurrence |
| `t{char}` | Just before the next occurrence |
| `T{char}` | Just after the previous occurrence |

Lowercase looks forward and uppercase looks backward. For example, `f/` jumps to the next slash on the line, while `t/` stops just short of it. Afterward, `;` repeats your last f/F/t/T motion, and `,` repeats it in the reverse direction.